**Q: My understanding is that a customer using Amazon Q in Connect for self-service can still get passed to a human. Correct?**

Correct. Anthropic's case study lists seamless handoff to agents when needed among the features that Amazon Q in Connect offers end-customers. Amazon Q in Connect is Amazon Connect's customer service assistant, and it uses Claude to provide three other things to the people seeking support. They get instant, conversational self-service options across multiple channels. Natural language understanding is used to disambiguate complex customer issues, meaning to work out what an unclear request is about. Responses and recommendations are personalized, based on the customer's history and context.